Because items left out of a quarterly tax estimate can meaningfully lower the final number, the accountant has to be told about them in order to apply them. Depreciation / Section 179 and the self-employed health insurance deduction are two examples of such exclusions. Claude is therefore instructed to list the exclusions in every output and flag them for the accountant, a requirement of the tax-season-organizer skill in Anthropic's small-business plugin.